# Annotated request: opening a migration agent with a required plan

This Python request starts a long database-migration agent with the advisor tool (beta). The executor model does the work, and Claude Opus 5.6 advises. `EXECUTOR_MODEL` stands for your executor's model ID.

```python
client = anthropic.Anthropic()

tools = [
    {
        "type": "advisor_20260301",
        "name": "advisor",
        "model": "claude-opus-5-6",
        "caching": {"type": "ephemeral", "ttl": "5m"},
    }
]

response = client.beta.messages.create(
    model=EXECUTOR_MODEL,
    max_tokens=4096,
    betas=["advisor-tool-2026-03-01"],
    tools=tools,
    tool_choice={"type": "tool", "name": "advisor"},
    messages=[{"role": "user", "content": "Plan and write the schema migration."}],
)
```

**`caching`** applies to the advisor's own transcript within this conversation. Every advisor call writes a cache entry. The following call reads up to that point and pays only for the segment added since.

**`tool_choice`** forces the consultation on this request. It works only if the executor accepts forced tool use and the request avoids manual extended thinking (`thinking: {type: "enabled"}`) in favor of adaptive thinking. Breaking either condition returns `400 invalid_request_error`. Java and PHP name the field `toolChoice`, while C# and Go name it `ToolChoice`.

**`max_tokens=4096`** limits executor output only. The advisor's sub-inference is outside that limit, and it draws nothing from a task budget applied to the executor. To cap advice length, put a `max_tokens` field inside the advisor tool definition.

**Not shown: executor-side caching.** The response contains an `advisor_tool_result` block that the executor can cache like other content. In a later request, place a `cache_control` breakpoint after it. This hits for both the `text` and `encrypted_content` variants, because the executor always sees the advice as plaintext. It works independently of the `caching` field above.